On his first week back from leave, Darnell, a product designer, needs to know where the checkout redesign stands. He would rather not interrupt three colleagues or scroll through weeks of tickets to piece it together.

His team works in Linear, the product development system listed in the Claude Marketplace as "Powered by Claude." Among the things the listing says users can do is "Find answers quickly": ask questions about ongoing work and get answers grounded in the team's workspace. Darnell can therefore put his question about the checkout redesign to Linear directly. The grounding is the point for him, because according to the listing the answer draws on his own team's workspace, which is where the redesign work is being tracked.